The import from Claude for Government Web is one of the items a tenant administrator reviews after adding an organization in Claude for Government. An organization is a workspace with its own users and product settings. If the people who will be in the new organization still need to import from Claude for Government Web, the administrator should check that the import is enabled in that new organization.